**Authorizing a connection that belongs to someone else**

Bob opens a link, finishes an OAuth authorization with a third-party service, and thinks he has authorized his own connection to a server he uses. In fact the link was generated for Alice, a malicious user of that same benign server, who triggered the request and passed the URL to Bob instead of opening it. The 2026-07-28 Model Context Protocol (MCP) specification describes this as phishing via URL mode elicitation, the mode that directs users to external URLs. It can occur when the MCP server is an OAuth client of the third party and has no proper mitigation.